**Q: I asked for the Claude login email in my laptop's browser, but I opened it on my phone because that's where I read mail. Now my phone is showing a code and I'm still not logged in. Did I break something?**

Nothing is broken. The login email's link behaves differently depending on where you click it. On the same device that requested the email, the link redirects you automatically to your logged-in Claude account. On a different device, clicking "Sign in with Claude.ai" generates a verification code instead. Enter that code on the original device where you requested the email, which in your case is the laptop's browser. To skip the code next time, open the email and click the link on the device you are logging in from.